**Q: We have two telemetry destinations set up in the Claude API, and both cover our production workspace. I'm nervous that if I delete one of them, that workspace stops exporting spans entirely. Is that how it works?**

No. Deleting a telemetry destination affects only that destination. Once you call the beta endpoint `DELETE /v1/organizations/telemetry_destinations/{destination_id}`, the Claude API stops sending spans to the destination you named. Spans from the workspaces it covered keep going to any other destinations that cover those workspaces.

In your case, the production workspace's spans continue to reach the second destination after the first is gone. Be sure which one you want to drop, since the deleted destination can't be read, listed, or restored.